When a climbing gym's membership vendor moved its integration to a new address, the developer updated the agent and left the stored token alone. The token is still valid, but the agent now gets authentication errors. In Claude Managed Agents (beta), a vault credential is paired with a Model Context Protocol (MCP) server by URL, and the two values no longer line up:

```text
agent url:                 https://members.example.com/v2/mcp
credential mcp_server_url: https://members.example.com/mcp
```

A changed path breaks the match, and so would a different subdomain or a non-default port. With no matching credential, the platform attempts the connection unauthenticated. Because this server requires authentication, the session emits a `session.error` event of type `mcp_authentication_failed_error`. The remedy is a vault credential whose `mcp_server_url` refers to the same server as the agent's `url`. On Amazon Bedrock, AgentCore Gateways replace server URLs.